**Where do the output files go after I run `claude plugin eval`? I ran my suite in Claude Code and can't find anything saved.**

Look inside your eval directory, the folder that holds the suite (`evals/` in a plugin). Any `claude plugin eval` run with at least one case creates a `results/<timestamp>/` directory there, and it contains two files: `aggregate-result.json` and `report.html`.

Where that directory sits depends on how you pointed the command at the plugin. With a path target, as in `claude plugin eval .`, it is under the plugin. If you passed the plugin by name, it is under your current directory instead, so check the folder your shell was in. To choose the location yourself, pass `--output-dir <dir>`.